**A backup without screenshots**

A high school chemistry teacher has been taking screenshots of chats to preserve what Claude remembers about his classes. He wants a plain backup, and he may try the same context in another AI service.

Claude's memory can be exported straight from a chat, in both the new and the legacy memory experience. He sends Claude this message:

```
Write out your memories of me verbatim, exactly as they appear in your memory.
```

Then he copies the reply and pastes it into a local file on his computer. That file serves as a backup, and he can bring it to another AI service. As an alternative to asking in chat, he can view his memory exactly how Claude sees it by going to **Settings > Your Claude** and selecting "Manage" next to **Your memory**.